# Code review: adding a stream idle timeout to `gateway.yaml`

**Change under review:** a platform engineer edits the configuration of a Claude apps gateway so that Claude Code streams stay open through long thinking.

```yaml
managed:
  policies:
    - match: {}
      cli:
        env:
          CLAUDE_STREAM_IDLE_TIMEOUT_MS: "1800000"
```

**Shape: approved.** The variable sits in an `env` entry under the `cli` key of a `match: {}` policy, with its value as a quoted string. A policy is the gateway's mechanism for delivering Claude Code settings to developers, and this layout is correct for one keyed `cli`.

**Question 1: is this policy new?** The diff shows the whole block as added. If this is the first policy on the gateway that delivers settings, its default effect is to turn off most MDM and `managed-settings.json` settings. Please check how Claude Code combines managed sources before merging.

**Question 2: are there other policies?** If `gateway.yaml` already has policies delivering Claude Code settings to the developers this change is meant for, the `env` entry belongs in each of them. Use the key that each policy already has, whether that is `code`, `cli`, or `settings`.

**Question 3: which sessions need the value?** Settings under `cli` reach terminal sessions, IDE extension sessions, and Agent SDK sessions. The pull request description also mentions developers who work in Claude Desktop's Code tab. Covering that tab is a separate decision between the `cli` and `code` keys, so please settle it explicitly instead of assuming this block handles it.

**Verdict:** mergeable once the three questions have answers.